**Five mistaken beliefs about Agent Skills in the Claude Messages API**

Agent Skills are packaged instructions, scripts and resources that run in a container through the code execution tool. Each belief below is followed by its correction.

*"The finished document is in the response."* An Excel, PowerPoint, PDF or Word file is created during code execution, and the response carries only a `file_id` for it. The content comes from a Files API download.

*"The Files API is only for downloads."* It also supplies inputs. A file that a Skill should work on is uploaded with the Files API and referenced in the request with a container upload block.

*"Message history is enough for a follow-up question."* The execution state travels with the container ID. After a Skill builds a sales dataset, a question such as "What was the total revenue?" goes in a request whose `container` sets `"id": response1.container.id`. That request lists the `skills` again and includes the code execution tool again.

*"A resumed request finds its container automatically."* When a long-running operation stops with `pause_turn`, the next request has to name the container. Without the ID it runs in a new container, and the turn's earlier files are lost. The ID goes in the `id` field of the `container` object, next to `skills`.

*"The assistant turn is always replayed the same way."* The Python SDK examples use two forms:

```python
# Resuming after pause_turn: everything, unchanged
{"role": "assistant", "content": response.content}

# Ordinary follow-up: text blocks only
{
    "role": "assistant",
    "content": "\n".join(
        block.text for block in response1.content if block.type == "text"
    ),
}
```

In both cases the next request also sends the earlier container ID.